**Q: What does the Claude API send back when I successfully update a federation rule? Just a status code?**

You get the rule itself. A successful call to the beta Update Federation Rule endpoint, `POST /v1/organizations/federation_rules/{federation_rule_id}`, returns HTTP 200 with a `BetaFederationRule` JSON object, which is the authorization rule that binds an external OIDC identity to Anthropic. Its `type` field is `"federation_rule"`. An excerpt:

```json
{
  "id": "fdrl_01SDCCSbTxrXDpWc1phhtcfK",
  "name": "prod-deploy-pipeline",
  "type": "federation_rule"
}
```

The call needs an OAuth access token with the `org:admin` scope, obtained from `ant auth login --scope org:admin` or a workload identity federation rule. Admin API keys are not accepted. Updating an archived rule returns 400, so create a new rule in that case.